**Q: How can I tell which scores in a trade-study-report memo are hard results and which are softer?**

Look at the basis label. In the trade-study-report skill of the Claude for Manufacturing plugin, every score carries one of three bases, shown per cell and counted in the memo header:

- `analysis` is a result from simulation, test or the `analysis_results` field of the `design-space-explore` variant manifest, for example an FEA deflection of 0.12 mm.
- `estimate` is computed from model values by a stated formula, with its inputs, such as stiffness scaled as t³ from `wall_thickness`.
- `judgment` is a person's rating, as in "Machinability 3 of 5, J. Okafor."

The header counts show how many scores of each kind went into the study.